**`${CLAUDE_PLUGIN_DATA}` as the place for dependencies Claude Code can't install**

`${CLAUDE_PLUGIN_DATA}` refers to a Claude Code plugin's persistent data directory. It is where a plugin should install, from a hook, any dependency that Claude Code's automatic Node.js dependency install can't provide. Four cases call for this approach:

- packages that need their lifecycle scripts to build, since the automatic install runs with `--ignore-scripts`
- Python dependencies
- plugins locked with Yarn or pnpm
- dependencies that aren't registry packages, such as git dependencies